**`/code-review`** is a Claude Code slash command whose behavior changed in version 2.1.274. For every model that has no tuned settings of its own, the command now uses leaner inline review prompts instead of spawning many review subagents. The change is stated for those untuned models only.

```
/code-review
```